Voltn is a European file sharing and collaboration platform, and it has a connector listed in the Claude marketplace. According to the listing, the connector gives Claude secure access to a user's Voltn space. The user can then search, read, organize and share documents by asking in natural language. The listing says this access runs with each user's own permissions and comes with a full audit trail.